A Claude Code cloud session runs your task in a cloud VM that starts from a fresh clone of your repository. Claude can reach anything you have pushed to the repo, including the repo's `CLAUDE.md`, but whatever lives only on your machine stays behind. Closing your laptop does not stop the session, and you can check on it or steer it from any device.